**Q: Our backend learns about tool calls in Claude Managed Agents purely through session webhooks. After enabling async tools, can I still count on one webhook per call?**

No. Session webhooks do work in a Claude Managed Agents session that has async tools, but the support comes with a caveat: a call might get no webhook. A backend that treats webhooks as a complete record of calls can therefore miss some, and the absence of a webhook doesn't prove that no call happened. Review any logic that assumes a one-to-one match between calls and webhook deliveries before you switch async tools on. Managed Agents is in beta, and requests use the beta header `managed-agents-2026-04-01`.